# Design note: two limits and one loop in the Ruby MCP client

The Ruby chatbot client from the Model Context Protocol (MCP) client tutorial sends queries to Claude through the Anthropic Ruby SDK and runs MCP tools on Claude's behalf. Three constants shape that work:

```ruby
ANTHROPIC_MODEL = "claude-haiku-5-5"
MAX_TOKENS = 10000
MAX_TOOL_TURNS = 10
```

**Token ceiling.** `claude-haiku-5-5` thinks adaptively unless it is told otherwise, and `max_tokens` is a single cap that covers thinking and the reply together. The value 10000 leaves room for both.

**Turn ceiling.** The client's query method, `process_query`, works in turns. During a turn it executes every tool that Claude requested, returns the results in one message, and calls Claude again with the tools still attached. The loop ends when Claude answers without a tool call or when `MAX_TOOL_TURNS` is reached.

**Exit test.** The SDK represents each block of `response.content` as an instance of a class, so a `case` statement sorts them. Text comes from `Anthropic::Models::TextBlock`. Tool requests arrive as `Anthropic::Models::ToolUseBlock` objects, which carry `id`, `name` and `input`. Inside the loop, with `final_text` as an array of output lines:

```ruby
tool_uses = []
response.content.each do |block|
  case block
  when Anthropic::Models::TextBlock
    final_text << block.text
  when Anthropic::Models::ToolUseBlock
    tool_uses << block
  end
end

return final_text.join("\n") if tool_uses.empty?
```

**History order.** After the tools have run, the conversation grows by two messages. Claude's response goes in first under the `assistant` role, and a single `user` message holding all the tool results follows it. Every `tool_use` block needs a matching `tool_result`, which is why no requested tool is skipped within a turn.